# Design note: what authors of hooks, plugins and mods should account for in Claude Code 2.1.336

**Scope.** This note covers extension work affected by Claude Code 2.1.336 (December 3, 2026): hooks delivered by an organization, plugins meant for claude.ai, and mods that draw their own panes.

**Hooks can arrive from the console.** For an organization managed in Anthropic's Enterprise Admin Console, the release made hooks and a status line part of the settings Claude Code applies. Hooks stored in the console earlier were included. Treat anything saved there as live.

**Do not depend on the organization's base URL.** Managed hooks, managed MCP servers and credential helpers no longer get an `ANTHROPIC_BASE_URL` that a console organization sets. To see how the organization's sign-in relates to a user's own `ANTHROPIC_BASE_URL`, and which AWS profile the organization picked, look at the rows that 2.1.336 added to `/status`.

**Keep `bin/` empty in plugins bound for claude.ai.** claude.ai refuses a plugin that has files in its `bin/` folder. The release gave `claude plugin validate` a warning for this and made `--strict` fail on it, so the strict form is the one that blocks such a plugin before it ships.

**Two new tools for mods.**

| Name | Purpose |
|---|---|
| `$.process.open` | Holds a long-lived child process |
| `view.isScrolledBack` | Tells when the fullscreen transcript is scrolled away from the bottom |

A mod that needs a helper process to stay alive uses the first; one that should behave differently while the user reads earlier output uses the second.